**We already run an Inference hooks server for prompts. What's involved in adding a Purview label check for uploads?**

Follow the **Turn on file checks (beta)** step of the Inference hooks setup for Claude Enterprise. Update your AI security server before turning on **Check files**, because a server that doesn't recognize file frames normally answers `allow` to them and lets every file through. Among your file rules, add one that reads `file.sensitivity_labels.type` in each file frame. That field gives Anthropic's result from looking for Microsoft Purview sensitivity labels: `found`, `unreadable`, `not_applicable` or `not_checked`. Keep returning verdicts for prompts as well, since **Test connection** sends only a test prompt. Before you depend on the rule, test it with files that your own organization labeled.